**Reading more than 1000 rows of Claude for Government analytics**

One page never holds more than 1000 rows, which is also its size by default; it can be made as small as 1 row. Next to `data` and `data_refreshed_at`, a response has `has_more`, which says whether rows remain, and `next_page`, the value that fetches them. In the Analytics API (beta), that value goes into the `page` query parameter of the following request, and the page size is controlled by `limit`.

```
limit=500&page=<next_page value>
```